# Self-Test: Interpreting Eval Hill-Climb Results

These questions concern the final report of `/claude-api hillclimb`, which improves a Claude-powered app over several rounds against a fixed eval. The train split holds the cases read during iteration, and the test split is held out. The numbers are invented for practice.

**Question 1.** Train rises from 60% to 72% to 83% over the rounds while test stays near 61%. What must the report do?

*Answer.* It states outright that the two columns are diverging. Side by side they trace the generalization gap. The train climb is only supporting detail and cannot be presented as the result.

**Question 2.** Which columns make up the per-round table, and how are small movements displayed?

*Answer.* The round, a one-line description of the change, the train score, the test score, and the guardrail columns with their ratios to baseline. Only deltas that exceed noise are flagged. The others are greyed out or suppressed so the reader notices what really moved.

**Question 3.** Twenty attempts scored zero for assorted reasons. Is "20 failures" enough?

*Answer.* No. With mixed causes, the report breaks the count into refusals, harness or serving errors, timeouts, and genuine capability misses, because a lone rate hides that composition.

**Question 4.** The loop compared two models. The eval harness rejects the tool-calling convention of one of them only. Is that model weaker?

*Answer.* Those attempts don't show that. They reveal a harness bug that confounds the comparison. Classify failures for each model first, then report the gap in two versions: with the affected attempts and without them.